An administrator at a Claude Enterprise organization who wants a script to fetch an Access bundle's plugins, or to swap in a new set of GitHub repositories, has had endpoints for both jobs since December 3, 2026. Repositories and plugins can each be read and replaced. The endpoints are in beta and go with the `experimental-claude-tag-2026-10-21` beta header. They are part of the Claude Tag API.